**Writing a runbook entry for removing ZDR from an end customer**

*Q:* I'm documenting offboarding steps for our Claude API product. Our end customers applied to Anthropic for zero data retention (ZDR), and we may decide to stop offering it to one of them. My draft says: reroute their traffic, then send a heads-up afterward. Good enough?

*A:* Swap the two steps. Tell the end customer first, before you change anything. After they've been notified, move their requests from your workspace with ZDR to your workspace with 30-day retention, the same workspace that serves end customers Anthropic hasn't approved. Your runbook entry should read: step 1, notify the end customer; step 2, route their requests to the 30-day retention workspace.